**I'm pretty new to selling abroad on Etsy and honestly have no idea which language to tackle first. Can the Translate Listings for Etsy plugin help before I've translated anything?**

It can, through its `choose-languages` skill. That skill, one of five in the Translate Listings for Etsy plugin from the Claude marketplace, shows which languages your Etsy shop has turned on and helps you choose which of them to translate into first. Its description says to use it when a seller asks about Etsy languages, about selling abroad, or about where to start with translations, so your question is one it is meant for.